Status 413 on a Claude Managed Agents (beta) session create call points to a request body larger than 32 MB. Status 400 can come from the list of opening events: it may hold two or more `user.define_outcome` events, a `user.define_outcome` event may be missing its `rubric`, or the file-sourced `document` content blocks may total more than 100 over all events combined. The field to inspect for these three 400 cases is `initial_events`.